A user who tries to launch a Claude Code cloud session from claude.ai/code or the Desktop app may have the request turned down by the server because of the chosen model. This happens when the organization's server-managed settings, delivered from the admin console, contain a non-empty list of permitted models and the choice isn't on it. Starting on a permitted model and changing later doesn't get around the restriction, since a mid-session switch to an excluded model is refused too. Both rejections come from the `availableModels` allowlist.